# Exercise: Is This Event Sequence Valid?

Each sequence shows the events of one workflow run in Claude Managed Agents (beta). A workflow run executes a program that the agent wrote to run other agents. The `workflow_run.` prefix is left off the event names. Decide whether a client must accept each sequence.

**A.** `created`, `status_idle`, `status_running`

Yes. An agent that starts a run after the session's budget is reached gets a run that begins idle, meaning paused, and `status_idle` might come before any `status_running`. Raising or removing the budget starts the work, provided that no interrupt also paused the run.

**B.** `created`, a long silence, `status_running`

Yes. `status_running` marks the start of the run's work, and that can come a while after `created`. Show the run as running only then. The event repeats on each resume from a budget pause, while a resume after an interrupt might not send it.

**C.** `created`, `status_running`, `status_idle`, `error`, `status_ended` with `timeout_error`

Yes. The run stayed paused until its lifetime limit passed. The agent can set that limit at the start. Pauses don't hold the clock, and time spent waiting on your client counts too.

**D.** `created` lists three phases, only two start, and `status_ended` reports `{"type": "completed"}`

Yes. A listed phase (a named stage of the run) can fail to start even in a run that completes.

**E.** `phase_started`, `phase_started`, `phase_ended`, `phase_ended`

Yes. Phases run one at a time, in listed order and at most once each, but the API gives no guarantee of it. Match each end to its start by comparing `phase_started_id` with the start event's `id`. Get the label by looking up `workflow_run_phase_id` in the `phases` of `created`, and allow for an ID that isn't listed there.